**Q: My page is plain HTML and JavaScript with no build step. I suppose npm is the only way to get the Zoom Apps SDK?**

It isn't. The Zoom Apps SDK loads in two ways, and the zoom-apps-sdk skill in the Zoom plugin for Claude offers the CDN script for vanilla JavaScript:

```html
<script src="https://appssdk.zoom.us/sdk.js"></script>
```

The other route is npm, which the skill recommends when you use a framework. You run `npm install @zoom/appssdk` and then import the package:

```javascript
import zoomSdk from '@zoom/appssdk';
```

One caution applies to the CDN route: the script defines `window.zoomSdk` globally, so store it under a different variable name and do not declare `let zoomSdk`.